Why might a request for 20 members of a Claude Enterprise group come back with 17 entries when more results are still waiting? The listing is restricted to current members of the enterprise's organizations, so pages can run shorter than `limit`. Counting entries is therefore an unreliable way to detect the last page from the Admin API's `GET /v1/organizations/rbac_groups/{rbac_group_id}/members`. The value to check is `has_more`, which is `true` when the list is not finished.